**When the thinking is the product**

A strategy consultant assumed that a coding assistant had nothing to offer someone who writes no software. PwC partner Ussama Baggili, interviewed in Anthropic's customer Q&A, described how his own view moved. He said PwC is trying to get people thinking differently by treating Claude as a capable colleague. He began with coding, which he called the obvious entry point. He then found that much of what Claude Code is good at is analysis, meaning working through the problem before any code gets written. His early realization, in his words, was that "the analysis itself was the deliverable": one could take it and polish it. Baggili said that seeing this changed how he thought about who should be using Claude Code.